**I assumed Managed Agents was covered by zero data retention and that session transcripts vanish when a run ends. Is that right?**

Both assumptions are mistaken. Claude Managed Agents (beta) is not eligible for zero data retention (ZDR). One exception exists: self-hosted Managed Agents under Legacy ZDR. Agents that use Anthropic-managed cloud sandboxes fall outside that exception.

As for transcripts, sessions in Managed Agents are stateful resources, and a session's transcript stays stored until you delete it. Finishing the work does not remove it. If you want a transcript gone, deleting it is a step that you take yourself.